**Reading an example service account record**

Three timestamps, three actor ID fields and five other fields (`id`, `description`, `name`, `organization_role`, `type`) make up this JSON body:

```json
{
  "id": "svac_01SDCCSbTxrXDpWc1phhtcfK",
  "archived_at": "2019-12-27T18:11:19.117Z",
  "archived_by_actor_id": "archived_by_actor_id",
  "created_at": "2024-10-30T23:58:27.427722Z",
  "created_by_actor_id": "created_by_actor_id",
  "description": "description",
  "name": "ci-deploy-bot",
  "organization_role": "admin",
  "type": "service_account",
  "updated_at": "2024-10-30T23:58:27.427722Z",
  "updated_by_actor_id": "updated_by_actor_id"
}
```

The record describes a service account, an organization's named non-human identity. It is the example 200 response of the Claude API's beta Get Service Account endpoint, which retrieves such an account by ID.